**Worked example: reading a Get Plugin response**

An administrator at a Claude Enterprise organization (the only kind with the Claude API's Plugins API, provided HIPAA readiness is not enabled) calls Get Plugin, `GET /v1/organizations/plugins/{plugin_id}`, and receives this sample 200 body:

```json
{
  "id": "plugin_01JyHfbRkZvD1gW7oTqXc3Ne",
  "components": [
    { "description": "description", "name": "review-pr", "type": "skill" }
  ],
  "content_scan": {
    "assessment": "warn",
    "reason": "credential_exposure",
    "status": "completed"
  },
  "created_at": "2026-03-14T09:26:53.589793Z",
  "created_by": {
    "email_address": "user@example.com",
    "type": "user_actor",
    "user_id": "user_01WxYzAbCdEfGhJkMnPqRsTu"
  },
  "description": "Reviews pull requests against your team's conventions.",
  "display_name": "Code Review Helper",
  "latest_version_id": "pluginver_01KaZmQpRsTuVwXyZ2b4c6d8",
  "manifest_version": "1.2.0",
  "marketplace_id": "marketplace_01HxQ3v9KpZ2mTn8RwLc4Ys7",
  "name": "code-review-helper",
  "organization_installation_preference": "auto_install",
  "organization_installation_preference_inherited": true,
  "owner": { "type": "organization" },
  "reach": "contained",
  "served_version_id": "pluginver_01K9wPcHd4Rm2Tx8Vq6Ln3Sb",
  "served_version_pinned": true,
  "type": "plugin",
  "updated_at": "2026-03-14T09:26:53.589793Z"
}
```

*Which Plugin is it?* The object's `type` is `plugin`. Its `name` is `code-review-helper`, its `display_name` is "Code Review Helper", and `manifest_version` reads `1.2.0`. The `owner` has the type `organization`, `marketplace_id` holds a `marketplace_` ID, and `created_by` gives an `email_address`, a `user_id` and the type `user_actor`. Timestamps appear in `created_at` and `updated_at`.

*What does it contain?* The `components` array has one entry, `review-pr`, of type `skill`, with its own `description`.

*What did the content scan report?* In `content_scan`, the `status` is `completed`, the `assessment` is `warn`, and the `reason` is `credential_exposure`.

*Which version is served?* The two `pluginver_` IDs do not match: `served_version_id` ends in `Ln3Sb` while `latest_version_id` ends in `4c6d8`. The boolean `served_version_pinned` is `true`.

*What about installation?* `organization_installation_preference` is `auto_install`, the boolean `organization_installation_preference_inherited` is `true`, and `reach` is `contained`.